**New to this. The log says `the work item carried no sessions token` and the job dies. I set my environment key, so which credential did I miss?**

The missing piece is the work item's own `secret` (`Secret` in C# and Go), a per-session value that has to reach the worker for memory stores to work. In Claude Managed Agents (beta), a self-hosted worker that doesn't get it logs that line and fails the work item. Go reports it as `ErrSessionMemoryNoToken`.

Two things can cause this. Your code may not be forwarding the `secret`, in which case forward it to the worker. Or memory stores on self-hosted sandboxes may not be enabled for your organization. If your worker polls and runs sessions in a single process and the line still appears, contact support.